A quantitative analyst hears that a new model got much better at answering questions about financial documents and asks how much better, and whether it simply cites more accurately. Hebbia's July 2026 numbers address both points. On Hebbia's test of question answering and citation finding over financial documents, Claude Fable 5 posted about a 20% relative gain in accuracy. Hebbia researcher Joe Renner said it was the best he had seen from any new model. Citation match held roughly steady. Renner believes the improvement comes from Claude Fable 5 better understanding the evidence it finds. That explanation is his belief, and the 20% is a relative figure from Hebbia's finance-specific benchmark, which pits each new model against the one it would replace.